A healthcare organization that wants to start using Claude has two access options, according to Anthropic's healthcare solutions page, which addresses teams ranging from health startups to enterprise organizations. The page states the choice in one sentence: "Healthcare customers can access Claude via Claude for Enterprise and the Claude Platform."  Those two offerings are the ones Anthropic lists for getting started.